**Q: `user_profile_id` on a Claude messages call: I just drop in the user ID from my own database, right?**

No, the value comes from the Claude API. The `user_profile_id` parameter of `client.messages.create` in the TypeScript SDK takes the profile id returned by the user profiles API. Create a profile with `client.userProfiles.create(...)`, keep the id that comes back, and pass it with the message request. In the example, `profileId` holds that returned id.

```typescript
const response = await client.messages.create({
  model: "claude-opus-5-6",
  max_tokens: 16000,
  user_profile_id: profileId,
  messages: [{ role: "user", content: "Suggest a name for my bakery." }],
});
```

User profiles are non-beta, and `client.userProfiles` also offers `.retrieve(id)` and `.list()`.